Workload Authorization Grant (WAG) became available in beta according to an entry in Anthropic's changelog dated December 8, 2026. WAG is an open standard built on OAuth that gives each agent its own short-lived credential. The beta came in two forms depending on the product: a public beta for Claude Tag, and a private beta for Claude Managed Agents, where an organization has to request access.